**"Absent is also not one hundred percent"**

"Absent is not zero, and absent is also not one hundred percent." Multiplying by 1.0 in place of an unknown OEE component inflates the composite, so the error flatters the plant. The correct output lists whichever of availability, performance and quality could be computed and declares composite OEE unavailable. This instruction extends the shared `absent-is-not-zero.md` file of Claude for Manufacturing to OEE, and the plugin's `daily-production-report` skill ranks it as its most important OEE rule.